**`{"type": "disabled"}` inside a merged update**

`{"type": "disabled"}` is an example of a setting sent with a new `type` in an agent's `multiagent` block, the delegation configuration in Claude Managed Agents (beta). Updates merge when both the stored block and the update are of type `multiagent_20261001`, but a setting whose `type` changes is not merged. It replaces the stored setting, and the fields it omits take their defaults. In Python, with `client` as the SDK client and `agent` as an existing agent:

```python
updated_agent = client.beta.agents.update(
    agent.id,
    multiagent={"type": "multiagent_20261001", "workflows": {"type": "disabled"}},
)
```